**Can my Dockerized Claude Agent SDK agent get a public URL without me running a server?**

My agent works fine in a container on my laptop, but a teammate needs to call it and I really don't want to babysit a VM. Do I have to repackage it for some serverless platform?

**Answer:** No repackaging is needed if you follow tier 2 of the Claude Cookbook recipe "Hosting your agent". It takes the very Dockerfile used in the Docker tier and runs it on Modal, a managed serverless host, through `modal.Sandbox`. You get a public HTTPS URL, scale-to-zero, and no servers to look after.

Treat that URL with care. Because it is public, anyone who gets hold of it can spend your Anthropic API budget unless something protects it. The recipe guards it with a bearer token generated for each deploy.